`price-for-target-profit` is a skill in Product Pricing for Etsy, a plugin listed in the Claude marketplace. It works out the Etsy price needed to earn a chosen profit or margin after all fees and costs. The skill is meant for when a seller asks what to charge, how to price an item, what the minimum price is, or where break-even falls on Etsy.